After lunch, game developer Lena wants to ask her agent for one more change, but the container that did the morning's work has already exited. She fears the files went with it.

They remain. In the self-hosted Docker demo of Anthropic's claude-quickstarts repository, a container exits 60 seconds after its session idles, but the session's `/workspace` directory lives on a per-session Docker volume named `shs-ws-<session_id>`. When Lena sends the idle session another message with `ant beta:sessions:events send`, a new container picks the session up with the same `/workspace`, so the morning's files are there.

Because the volumes outlast the containers, cleanup is a step for her to take. Once a session is dead, she removes its volume with `docker volume rm`, substituting the session's ID:

```sh
docker volume rm shs-ws-<session_id>
```